On calm days, the storm-warning lookup that Marcus wrote in Rust for his roofing crew reports a failure, simply because there are no warnings. It also stumbles when a warning arrives without a description.

The `get_alerts` tool in the Model Context Protocol (MCP) Rust weather server tutorial (revision 2026-07-28, `rmcp` crate) handles both cases. A tool is a function the LLM can call, and this one returns readable text alongside structured JSON content. An empty result counts as success: the text is "No active alerts for this state." and the structured content is an empty array. Missing fields get defaults through `unwrap_or_else`:

```rust
event: props.event.unwrap_or_else(|| "Unknown".into()),
description: props
    .description
    .unwrap_or_else(|| "No description available".into()),
```

Here `props` holds one alert's properties. Area and severity also default to "Unknown", and instructions default to "No specific instructions provided". `CallToolResult::error` is used when the request to the weather service itself fails.